**Academy enrollments and beta access for Foundry and Bedrock Mantle in PHP**

Working with Academy enrollments from PHP became supported on 2026-12-21, when version 1.24.0 of the Anthropic PHP SDK shipped. Developers who reach Claude through the SDK's Foundry client or its Bedrock Mantle client also got something in that version: each of those two clients received `beta`.